"Can I change this myself, or do I need to file a ticket?" Tomasz, a sales team lead, uses Claude in his team's Slack channel every day and keeps sending that question to IT whenever he wants Claude to behave differently.

He is using Claude Tag, the product that puts Claude in Slack channels for organizations on Team and Enterprise plans. Control of its settings doesn't sit with one group. It is divided among admins, channel members, and users. The Claude Tag settings map lists every setting and says which of those three groups controls it.

Before writing to IT, Tomasz can find the setting in the map and read who owns it. Some settings clearly live on the admin page at `claude.ai/admin-settings/claude-tag`, such as the organization-wide **Enable Claude Tag in Slack**, **Direct messages**, and **Model** options at the top.